No Anthropic account team? The Anthropic sales team, reachable at https://claude.com/contact-sales, is then the place to ask about serving Claude to customers with their safety data in a bucket that you or they hold. Companies that do have an account team raise the question there. What they are asking for is Anthropic's approval to offer Enterprise Frontier Safeguards (EFS) to customers, which is in beta. A company lacking approval for its own use of EFS has to submit the EFS application before that.